# Glossary: what can be attached to an agent or session in Claude Managed Agents

Beyond its prebuilt tools, an agent in Claude Managed Agents can be given services, skills and material on disk. Each session (one run of the agent) executes its tools in a sandboxed container.

**MCP server.** The route to a third-party service such as GitHub, Linear or Slack. Every MCP server brings a credential with it, needed when the session is kicked off; the Linear MCP server, for instance, calls for a Linear API token.

**Custom tool.** A tool described by a name, a description and an input schema, whose calls are answered by handler code in the developer's own application. It is intended only for that situation.

**Prebuilt skill.** One of `xlsx`, `docx`, `pptx` or `pdf`, suited to jobs that output spreadsheets, documents, slide decks or PDFs respectively.

**Custom skill.** A skill attached through its `skill_id`. Prebuilt and custom skills share one allowance: no more than 500 in a session, counted together.

**File resource.** A file uploaded through the Files API and then attached to the session in this shape:

```
{type: "file", file_id, mount_path}
```

Seeded files are read-only.

**`github_repository` resource.** A repository placed on disk. Its inputs are the repository URL, an optional `mount_path`, an optional `checkout`, and a token supplied at session setup. The mount covers the filesystem only, so opening a pull request also requires the GitHub MCP server and its `create_pull_request` tool.